# Briefing: how well-written proposals still lose

**Subject:** the drafting reference of the grant-rfp-writer skill in Anthropic's Small Business plugin (repository anthropics/knowledge-work-plugins).

**A required form is absent.** The reference says a technically excellent response missing a required form scores zero. Its ordering rule, "Mechanics first, prose second," follows from that: a compliance matrix, meaning a checklist of solicitation requirements, comes before any drafting.

**A requirement was never tracked.** The matrix ties each requirement to the response section answering it, under five columns: Req, Source, Requirement, Answered in, and Status. No row is left without a status; the reference's sample shows values such as Draft, Not started and Missing 1. An untracked requirement is the one that gets missed, and evaluators are usually required to reject rather than allowed to overlook.

**Effort went to the wrong place.** A solicitation's evaluation section is the scoring rubric, published, and the skill treats it as instruction. The reference illustrates with this breakdown:

```
Technical approach       40 pts
Past performance         30 pts
Key personnel            20 pts
Price                    10 pts
```

Writing effort is meant to follow such point values. Small organizations, the reference says, routinely favor the part they find most interesting over the part worth the most, and the margin they lose by is one the reallocation would have covered.

**The response ran long.** Page limits are to be respected exactly, since over-length responses get truncated or rejected. The limit restricts what to include, and deciding what to cut counts as part of the job.

**The response was padded.** Evaluators get through many submissions in a sitting. The reference holds that a tight answer to the criteria is more pleasant to score and that this is worth real points.